Nothing in the deployment renews the proxy's certificate for a Claude Enterprise MCP tunnel when you issue that certificate yourself. No renewal job runs, and the setup component doesn't run either, so plan to renew ahead of the expiry date. This is a trade-off of the "Your own server certificate" option, which fits when the certificate authority's key must stay out of the deployment.